# Questions and Answers About `callTool` in a TypeScript MCP Client

`callTool` is the method that a TypeScript Model Context Protocol (MCP) client uses to run a tool on a server. The answers describe its use in the "Build an MCP client" tutorial (2026-07-28), where Claude requests tools through the Messages API.

**Where do the name and arguments come from?**
Both come from a `tool_use` block, the part of Claude's response that requests a tool:

```typescript
const toolArgs = toolUse.input as { [x: string]: unknown } | undefined;
result = await this.mcp.callTool({ name: toolUse.name, arguments: toolArgs });
```

**Does anything check the result's shape?**
Yes. `callTool` validates the result against the schema declared for the tool.

**Does a failing tool always raise an exception?**
No. A failure inside the tool comes back as a returned result whose `isError` is set. A `ProtocolError` is thrown in two other situations: the server rejected the call, or the result didn't fit the output schema.

**Who hears about those failures?**
Claude receives either kind as a failed tool result, which gives it the chance to fix the call and try again.

**What about a timeout or a dropped connection?**
Those are not returned to Claude. Any error besides `ProtocolError` stops the query, and the user sees it.

**Can the application read tool output itself?**
It can, through `structuredContent`, which carries data meant for direct use by the application. The tutorial client counts the entries when that field is an array and adds a line to its output list, `finalText`:

```typescript
if (Array.isArray(result.structuredContent)) {
  finalText.push(
    `[${toolUse.name} returned ${result.structuredContent.length} items]`,
  );
}
```